A spreadsheet of sample questions is the whole test plan for a lighting store's shopping assistant, and nobody runs through it on busy weeks. The developer wants checks that use the store's real lamps and fixtures and that run in the continuous integration (CI) pipeline.

Claude for commerce, the open-source blueprint for commerce agents on Claude, includes a Claude Code plugin with a command for this:

```
/author-commerce-evals
```

The command builds an eval suite in three parts. There is a runner for the evals, a first set of cases written against your own catalog, and a replay gate for CI. For the lighting store, the initial cases concern its own products, and the replay gate is the piece that goes into the pipeline. Installation instructions for the plugin are in the README of the repository at https://github.com/anthropics/commerce-agents.